`UserListParams.builder()` is one of the param builders that the Java SDK places under `com.anthropic.models.beta.organization.*` for the Claude Admin API, which manages an Anthropic organization. The object it builds is passed to the member list, and adding `.autoPager()` lets a plain enhanced for loop reach the members on all pages.

```java
var params = UserListParams.builder().limit(10).build();
for (var user : client.beta().organization().users().list(params).autoPager()) { /* ... */ }
```